Ngoc Anh Qureshi imports ceramic tiles for a small flooring shop, and most of her stock arrives by sea. She already uses Claude for drafting supplier emails and wonders whether it can also help her keep an eye on the boxes crossing the ocean. The Claude marketplace on claude.com lists a plugin for that purpose: Terminal49, whose listing carries the line "Track ocean shipments and containers."

To get it, she opens the listing at https://claude.com/marketplace/plugins/terminal49 and selects "Add to Claude," which opens in a new tab. The plugin suits her case because ocean freight is its stated subject: both the shipment as a whole and the individual containers that carry it.